An owner of an electronics store keeps allow and block lists for returns in AfterShip and wonders whether a chat assistant can help manage those lists.

The AfterShip Post-Purchase plugin for Claude, which connects a user's AfterShip data to Claude, includes tools for both kinds of list. For return allowlists it has `add_return_allowlist`, `list_return_allowlist`, and `remove_return_allowlist`. For return blocklists it has `add_return_blocklist`, `list_return_blocklist`, and `remove_return_blocklist`. The two sets mirror each other, with an add, a list, and a remove tool for each. These six sit alongside the plugin's other return tools, such as `approve_return` and `reject_return`, so the owner finds allowlist and blocklist handling in the same plugin used for reviewing and moving returns.